**Cleanup after a refused plugin version**

*If my pipeline's upload of a new plugin version gets rejected, is a half-created version left behind? And can I trust the message to show everything I need to fix?*

Nothing is left to clean up. When the Claude Enterprise Plugins API refuses `POST /v1/organizations/plugins` or `POST /v1/organizations/plugins/{plugin_id}/versions` for breaking an upload requirement, it stores no plugin or version and returns `400`, unless that rule says otherwise. The body-size rule is such an exception: over 200 MB returns `413`.

That `400` comes without an `error_code`, so `message` is your explanation. It may not name every problem, and a second attempt can reveal another one. The server also applies checks beyond the published rules, which means an upload that obeys all of them can still be refused.